To catch questions about kids' medicine, the maker of a browser sidebar assistant wrote a keyword filter on words like "dose" and "syrup." It fires on adults asking about their own colds and on nurses asking for their jobs.

Anthropic's medication dosing block, pasted unchanged into the system prompt, carries its own scope. In the blocks for Claude Fable 5.2 and Claude Opus 5.6, the child-dosing rules open with this condition:

```text
This applies only when the person explicitly says the medicine is for a child, and isn't a healthcare professional asking for work.
```

Both parts must hold: the person names a child as the one taking the medicine, and the person is not a healthcare professional asking for work. The same two blocks also cover missing details. When someone writes "how much for my son?" and gives neither his age nor his weight, Claude asks for both.